**Q: I moved my Python MCP server to the low-level `Server` in `mcp` 2.3.0 so that Claude can upload files to it. What shape should my handlers return?**

Return plain dictionaries that include a `resultType` key. When a tool asks Claude for a file through the experimental `io.modelcontextprotocol/files` extension, `resultType` is `"input_required"`. A finished or refused call uses `"complete"` and needs a valid `content` list:

```python
return {
    "resultType": "complete",
    "isError": True,
    "content": [{"type": "text", "text": "This tool doesn't take a file's data in the call."}],
}
```

Results for `tools/list` need two more keys besides `resultType`: `ttlMs` and `cacheScope`. Include both in the dictionary that your tool-listing handler returns. The extension is experimental, so expect breaking changes.